A developer is building a command-line poetry toy in Go. Users type a request, stare at a blank terminal, and then see the whole poem appear at once. She wants the reply to arrive piece by piece while Claude writes it.

Streaming in the Claude Messages API fits this goal: the response comes as a series of events. In the Anthropic Go SDK, `client.Messages.NewStreaming` opens the stream. It takes a context and an `anthropic.MessageNewParams` value with the model, the token limit and the messages.

```go
stream := client.Messages.NewStreaming(context.Background(), anthropic.MessageNewParams{
    Model:     "claude-opus-5-6",
    MaxTokens: 64000,
    Messages: []anthropic.MessageParam{
        anthropic.NewUserMessage(anthropic.NewTextBlock("Write a haiku")),
    },
})
defer stream.Close()
```

Here the request goes to `claude-opus-5-6` with `MaxTokens` set to 64000 and one user message made of a text block. She then reads the events with `stream.Next()` and `stream.Current()`.